**Hi all, first project with Claude. People run their weekly standup, and afterward they receive a summary. I wrote the prompt myself and they never touch it. Which class am I in?**

You're describing the typical meeting recap, which Claude Platform classifies as non-promptable. The two classes, promptable and non-promptable, depend on what end customers can do, and yours hold a meeting and get a summary of it. The stated reason is limited instructions.

The classification holds as long as you alone write the instructions and your end customers can't add to or change them. Should you later let them get open-ended output by tailoring the instructions in their own words, prompting edits to the recap, or opening a chat, the product becomes promptable.